Minutes Conversation Memory is a plugin listed in the Claude marketplace on claude.com. Its listing calls it "the private, owned conversation-memory layer for AI." According to that description, the plugin records, transcribes and searches meetings, voice memos and dictation, and it does all of this on the user's own machine. Once a conversation has been captured, any AI that the user connects can recall it.